"Where do I generate the secret token?" asks a new hire at an event photography service. He has used the Claude API before and expects to paste a string into an environment variable, plus a second, more privileged one for a script that manages workspaces.

Neither exists here. The company uses Claude Models on Google Cloud (Anthropic managed), where API keys aren't supported, and that includes Admin API keys. Requests authenticate with Google Cloud credentials, because Google Cloud handles access and billing for this offering.

The Admin API itself is still available for workspaces, so his script authenticates with Google Cloud credentials too. IAM permissions come from the `claude.googleapis.com` service, which must be enabled on the project or calls fail. If the script also reads usage or cost, `roles/claude.admin` is the only predefined IAM role that allows those calls.